Developers do not need to lower `max_tokens` on Claude Messages API requests to protect their rate limit. The same holds for `maxTokens` in Java and PHP and for `MaxTokens` in C# and Go. Raising the value costs nothing in rate limit terms, since only tokens actually generated are counted, and they are counted in real time. The limit that works this way is output tokens per minute (OTPM).